`clips:write`, described as "Manage your clips information", is a Zoom classic OAuth scope (an app permission with associated APIs). It covers Upload clip file, Upload clip multipart files, Initiate and complete the multipart file upload for a clip, Delete a clip(soft delete), Delete a comment and Remove the collaborator from a clip. `clips:write:admin` covers those six and adds Transfer clips owner. The two lists appear in `classic-scopes.md`, part of the oauth skill in the Zoom plugin of anthropics/knowledge-work-plugins.